An agency builds sales assistants and saves conversations to a database. To reproduce a bug, a developer replays a saved Claude Sonnet 5.6 conversation through a separate, unlinked account, and finds that the earlier reasoning is gone.

The cause is a rule about thinking blocks, the parts of a response that carry the model's reasoning. Blocks from Claude Sonnet 5.6 work only in the account that produced them or in a linked account. When they're sent from any other account, the API drops them.

Each stored conversation should be replayed through its original account, so it helps to record that account next to the conversation. Teams coming from Claude Sonnet 5, Claude Sonnet 4.6, Claude Sonnet 4.5, Claude Sonnet 4 or Claude Haiku 4.5 should check for this when migrating, because the requests can succeed while the reasoning goes missing.